`sandbox.network.allowLocalBinding` is a Boolean Claude Code setting, `false` by default. With `true`, sandboxed commands on macOS can listen on any local address, for example to start a dev server, and connect to any port on localhost. Two risks come with it. A command listening on a non-loopback address accepts connections from other machines, and an unauthenticated localhost service, such as a debugger, can act for the command outside the sandbox.

```json
{
  "sandbox": {
    "network": {
      "allowLocalBinding": true
    }
  }
}
```